**Troubleshooting: computer use returns a 400 after a model change**

*Symptom.* A desktop agent that worked before now gets a 400 once the model is switched to Claude Opus 5.5, Claude Sonnet 5.5, Claude Opus 5.6 or Claude Sonnet 5.6.

*What to check.* Look for the earlier computer use tool in the request. You can recognize it by the type `computer_20251124`, the beta `computer-use-2025-11-24`, and an entry with `name: "computer"` plus `display_width_px` and `display_height_px`. An agent loop written for it reads the action from `input.action`. This tool still works on the models and platforms that offer it, but these models restrict it.

*Cause by model.*

- Claude Opus 5.5 answers `computer_20251124` with a 400 on the Claude API and Google Cloud. Amazon Bedrock continues to accept it.
- Claude Sonnet 5.5 follows the same platform split. Falling back to `computer_20250124` does not help, since no platform takes that version for Claude Sonnet 5.5.
- Claude Opus 5.6 and Claude Sonnet 5.6 return a 400 for the earlier tools, and Amazon Bedrock is no exception.

*Fix.* Replace the old entry with the computer toolset, the current request shape:

```json
{"type": "computer_toolset_20260801"}
```

Leave out `name` and the display dimensions. The toolset is GA and needs no beta header. The agent loop changes too, because the action now arrives as the `name` of each `tool_use` block. To check both changes before cutting over to Claude Opus 5.5, run them on Claude Opus 5, which accepts the old tool as well as the toolset.